Priya, an associate at a private equity firm, has just had Claude fill in her buyout spreadsheet as a standalone Excel file. Before it goes into the investment committee pack, she wants a mechanical test that every formula actually calculates.

The lbo-model skill, part of the model-builder plugin in Anthropic's financial-services GitHub repository, makes this the first item on the checklist Claude runs after completing an LBO (Leveraged Buyout) model. The skill tells Claude to run the recalculation script against the workbook:

```bash
python /mnt/skills/public/xlsx/recalc.py model.xlsx
```

The run must return success with zero errors. The step matters for standalone files because those are built with Python and openpyxl, which write formula strings such as `=B5*B6` into cells, and the skill has Claude run `recalc.py` before delivery. When Claude works inside live Excel through Office JS, Excel recalculates natively and no separate step is needed.